**Path forms the plugin-structure skill rules out**

The plugin-structure skill in Anthropic's plugin-dev plugin has a "Never use" list for paths in Claude Code plugins, with three items:

- Hardcoded absolute paths, such as `/Users/name/plugins/...`
- Paths relative to the working directory, such as `./scripts/...` in commands
- Home directory shortcuts, such as `~/plugins/...`

For references to the plugin's own files, the skill prescribes the environment variable `${CLAUDE_PLUGIN_ROOT}` in their place.